A new paralegal at a logistics company has three items on her desk: a vendor contract that both sides have accepted, a lease whose attachments and company names need a last look, and an amendment that four people must sign in turn. She wonders which tool fits them.

All three match the stated uses of the signature-request skill in Anthropic's Legal Productivity Plugin. The skill's description names three occasions: when a contract is finalized and ready to sign; when verifying entity names, exhibits and signature blocks before sending; and when setting up an envelope with sequential or parallel signers. An envelope is the signature request created in an e-signature tool. Sequential signers sign one after another, while parallel signers do not wait for each other. The vendor contract fits the first occasion, the lease the second and the amendment the third.